A biology graduate student has installed Claude Code to help with analysis scripts. She learns better by watching something happen than by reading reference pages, and she has also heard a labmate mention a little pet in his terminal.

For learning, the command is `/powerup`, added in Claude Code 2.1.90. It offers interactive lessons that teach Claude Code features with animated demos. She types it at the prompt:

```
/powerup
```

Her labmate's pet came one release earlier. Claude Code 2.1.89 introduced `/buddy` for April 1st, and it hatches a small creature that watches you code. The two commands have separate jobs: `/powerup` teaches the tool's features through lessons, while `/buddy` was the April 1st addition that hatches the creature.